An IT administrator at a publishing house on Claude Enterprise has been asked to keep one heavy-using editor under $500 each month. He would like a working pattern to copy before reading through every option.

The documentation for the Anthropic Terraform provider, which is in public beta, shows this case as its example of the `anthropic_beta_spend_limit` resource, a cap on metered spend for one scope and period:

```terraform
resource "anthropic_beta_spend_limit" "example_beta_spend_limit" {
  amount = "50000"
  scope  = { user = { user_id = "user_01WxYzAbCdEfGhJkMnPqRsTu" } }
  period = "monthly"
}
```

Each line does one job. `amount = "50000"` is $500.00, since the amount is given in cents for USD. The `scope` line picks a per-user limit, and the `user_id` shown is a sample that he replaces with the editor's own tagged member ID. `period = "monthly"` makes the limit reset over a monthly window.